**My security skill keeps pausing for approval when it only needs to look at files. What options should I pass in the Claude Agent SDK?**

Pre-approve `Read`, `Grep` and `Glob`. In Python, build these options and pass them to `query()`:

```python
options = ClaudeAgentOptions(
    setting_sources=["user", "project"],
    skills="all",
    allowed_tools=["Read", "Grep", "Glob"],
)
```

In TypeScript, put the equivalent fields in the `options` object of `query()`:

```typescript
const options = {
  settingSources: ["user", "project"],
  skills: "all",
  allowedTools: ["Read", "Grep", "Glob"]
};
```

The setting sources load skills from the filesystem, `"all"` lets Claude invoke every discovered skill, and the tool list lets Claude inspect files without stopping for approval. That list does not restrict other tools. Claude Code ignores it when your organization sets `allowManagedPermissionRulesOnly` in managed settings.